**Q: Claude says "Please confirm your email" after OneLogin sign-in, and our developers get an email error in Claude Code. Related?**

They may well be. On Enterprise plans and Console organizations using SCIM provisioning, both are known symptoms of OneLogin sending Claude different emails through SCIM (which provisions seats) and SAML single sign-on (SSO, which handles login). In the "Please confirm your email" case, the address shown by the SSO callback differs from what the person typed at login. In the Claude Code case, the CLI reports an email mismatch error partway through authentication. A person can hit one or several of the symptoms, so compare which OneLogin field each mapping uses for email.